Kwame, a backend developer at a ticketing startup, needs something on the server that hands out signed tokens for a shared-browsing feature, and he would like to avoid writing it from nothing.

The quick start in the zoom-cobrowse-sdk skill, part of the partner-built Zoom plugin in anthropics/knowledge-work-plugins, generates Zoom Cobrowse SDK JWTs with a server-side token endpoint based on Zoom's official sample. Signing happens on the server because the SDK Secret must never be exposed client-side. Kwame clones the sample, installs its packages, writes a `.env` file holding `ZOOM_SDK_KEY`, `ZOOM_SDK_SECRET` and `PORT=4000`, and starts it:

```bash
git clone https://github.com/zoom/cobrowsesdk-auth-endpoint-sample.git
cd cobrowsesdk-auth-endpoint-sample
npm install

cat > .env << EOF
ZOOM_SDK_KEY=your_sdk_key_here
ZOOM_SDK_SECRET=your_sdk_secret_here
PORT=4000
EOF

npm start
```

He replaces the two placeholder values with the credentials from his Video SDK App's Cobrowse tab in Zoom Marketplace.